Swap or add? The answer depends on which model is the executor, meaning the model that performs the task and consults the advisor through the Claude API's advisor tool (beta). For a Haiku model (Claude Haiku 4.5) doing mostly coding or write tasks, remove the standard suggested blocks on timing and on handling advice, and put Anthropic's Haiku coding block where they stood. For an Opus model observed consulting too rarely, add the text Anthropic provides as the Opus checkpoint to the system prompt.